`.type`, `.errorType()` and `.Type()` are three spellings of one accessor across the Claude SDKs. Each returns the Claude API error type string, for example `"authentication_error"`. The Python, TypeScript, Ruby and PHP SDKs use the `.type` property. The Java SDK uses the `.errorType()` method, and the Go SDK uses the `.Type()` method with a capital T.